Zod schemas with `.strict()` enforcement are required for runtime input validation on all MCP tools by the "Implementation Quality" checklist in the mcp-builder skill's Node/TypeScript guide (anthropics/skills, for projects already on SDK v1). The schemas need proper constraints and descriptive error messages. Tool descriptions must be comprehensive, with explicit input/output types, return value examples and complete schema documentation. Error messages must be clear, actionable and educational.

```typescript
const UserSearchInputSchema = z.object({
  query: z.string()
    .min(2, "Query must be at least 2 characters")
    .max(200, "Query must not exceed 200 characters")
    .describe("Search string to match against names/emails")
}).strict();
```